**Tokens that show in usage but cost nothing**

An organization may see Claude tokens in `GET /v1/organizations/analytics/usage` with no token cost to match in `GET /v1/organizations/analytics/cost`, under either `amount` or `list_amount`. This happens when a commitment covers the requests. Its fee arrives through separate billing and is absent from the Usage and Cost Analytics API (beta). Such traffic was served under a Priority Tier commitment, and usage data labels it `service_tier: "priority"`.